Reading the rules and the resolution source of every contract is the process that, in Anthropic's account, distinguishes event contracts firms from other kinds of investment firm. When such a firm begins using Claude, Anthropic recommends three areas: newsflow, cross-venue pricing and contract resolution. Both the starting points and the distinctive process appear in the guide "The AI Investment Firm," on its "Key implementations by strategy" page.